Users who want to keep an extraction from clinical notes on disk have two possible destinations: a path they choose themselves, or `~/.claude/data/healthcare/clinical-note-extract/<run-id>/`. What gets written there is `records.json` together with the review. Claude is told to put this forward as an offer, under the Files item below the review table, in Step 4 of clinical-note-extract, a skill in the healthcare plugin of Anthropic's GitHub repository anthropics/healthcare.